**How an MCP extension reaches the core specification**

An optional Model Context Protocol (MCP) extension in Beta joins the core specification when a Standards Track SEP, one of MCP's numbered proposals, promotes it. Its other possible outcome is to become Stable, and promotion remains possible from Stable at a later time. Before any of this, the extension starts out Experimental. Skipping Beta is allowed only when the Core Maintainers waive it in a recorded vote. These rules of progression belong to the MCP extension lifecycle.